**I retrieved an `include` telemetry destination and can't see which workspaces are on it. Where are they?**

They are kept apart from the destination object. In the Claude API, when a telemetry destination uses `include` or `exclude` coverage, its workspace list isn't returned as part of the destination, so calling `GET /v1/organizations/telemetry_destinations/{destination_id}` shows configuration, state and recent delivery results but not the list. To read the list, list the destination's workspaces with a separate request:

```
GET /v1/organizations/telemetry_destinations/{destination_id}/workspaces
```

The same applies to an `exclude` destination: its list also has to be fetched through this endpoint.